**Silent failures in clinical note extraction**

The clinical-note-extract skill, part of the healthcare plugin in Anthropic's GitHub repository anthropics/healthcare, turns clinical notes into structured records. Its reference file `failure-modes.md` catalogs eight failure modes. According to that file, every worker rule in `rules.md`, and the completion report that the orchestrator produces under `SKILL.md`, exists because the failure it prevents was observed and measured in real chart-abstraction work at academic medical centers. A worker is the subagent that reads a note, and the orchestrator is the calling session that runs the workers.

Three of the eight failures are described as silent, meaning that the output carries no signal that anything went wrong.

The first is batched-document recall collapse (failure mode 1). When several notes are concatenated into one prompt, recall on the later notes drops sharply compared with processing each note alone. No error appears, and findings are simply absent. Rule 1, one note per call, prevents it.

Silent output truncation (failure mode 6) comes next. Asked to "list all X," the extraction model returns a subset and presents it as complete. The catalog adds that on long inputs the dominant error is omission, not hallucination. The guard is the orchestrator's completion report, step 4 of `SKILL.md`.

Unit/value confusion on numerics (failure mode 7) completes the group. Raw and percent-predicted values get swapped, pre- and post-bronchodilator values get swapped, or an implausible value such as FEV1 = 470% passes through. Rule 7, range-check numerics, addresses it.

Because these three leave no trace in the output, the file argues that their guards must be structural rather than a post-hoc check. It names one guard for each: one note, an explicit completeness count and a range flag.